One-time work and per-run work should be separated when writing code for Claude Managed Agents (beta). Per-run work stays small, as in this Python SDK line, where `agent_id` was loaded from storage and other arguments are omitted:

```python
session = client.beta.sessions.create(agent=agent_id)
```

The one-time work is creating the persisted agent config that the ID refers to. It goes in a setup script, or inside a block guarded by `if agent_id is None:`, and the call it contains is `agents.create()`.